**Routing a Docker Compose tunnel through the office proxy**

A small accounting software shop runs an MCP tunnel for Claude Enterprise with Docker Compose, exposing a support-ticket MCP server. After an office move, outbound traffic must go through a web proxy, and the developer needs to know which containers to tell.

The tunnel stack can reach Anthropic through an HTTP forward proxy. Two services in `docker-compose.yaml` need the address under `environment`, in this form:

```yaml
environment:
  HTTPS_PROXY: http://proxy.example.corp:3128
```

The edit differs slightly per service:

* `tunnel-client` already has an `environment` key, so only the `HTTPS_PROXY` line is added to it.
* `setup` needs a new `environment` key to hold the line.

If the shop deleted the `setup` service in order to use its own server certificate, it skips that service and edits only `tunnel-client`.